**API calls, events and OAuth under one layer**

Calling API operations, consuming webhook events and handling OAuth are three jobs that one Zoom layer brings together. API operations go through typed endpoint wrappers, events are handled by webhook consumer methods, and OAuth helper behavior is built into the lifecycle of the client. The Rivet SDK skill in the partner-built Zoom plugin for Claude calls the thing that does this an orchestration layer, and its name is Zoom Rivet.